**Polling an MCP event type that has no replay**

Replay, meaning resumption from a saved position, is optional for each event type in the MCP Events extension. Where a type lacks it, a polling client has nothing to store between calls and sends `null` as its cursor every time. SEP-3415 (Final, created 2026-10-05) lets the server indicate this case, at MAY strength, by answering `events/poll` with `"cursor": null` in place of a position value.